Dispatching a tool call in Java takes three steps when the Anthropic Java SDK's beta message types are in use. The application reads `toolUseBlock.name()` to learn which tool was requested, for example `"get_weather"`. It then needs a populated object of the tool class in place of JSON parameters. Finally, it invokes a method that it wrote on that class, after checking that the object is not `null`. The middle step is handled by `BetaToolUseBlock.input(Class<T>)`.

```java
static class GetWeather {
    public String location;
    public String execute() { return "Weather for " + location; }
}

// toolUseBlock is a BetaToolUseBlock
if ("get_weather".equals(toolUseBlock.name())) {
    GetWeather tool = toolUseBlock.input(GetWeather.class);
    IO.println(tool != null ? tool.execute() : "unknown");
}
```